# Decision Guide: When outreach-composer Stops or Hands Off

An outreach sequence is a scheduled series of messages, or touches, to one contact. The outreach-composer skill in Anthropic's Small Business plugin defines when a sequence ends early and who takes over.

| What happened | What the skill does |
|---|---|
| The contact replied | Stops and hands to the owner |
| An out-of-office reply came back | Stops until it expires |
| The contact asked to be removed | Stops permanently and records it |
| The email hard-bounced | Stops and marks the contact bad so no other skill retries it |
| Four touches got no engagement | Stops, since a fifth does not convert and only annoys |
| A quiet customer answered with a complaint | Stops and hands to `review-reputation` or `ticket-deflector` |
| A proposal was promised in a meeting | Hands off to `proposal-builder` |

**Why does any reply halt it?** The skill calls a follow-up that lands after an answer the clearest possible sign of automation.

**Why hand off a complaint?** The first re-engagement message sincerely asks what happened and does not sell. Continuing to sell over the complaint it draws out turns a quiet customer into a public review.

**What does the post-meeting sequence cover itself?** It has 2 messages over 10 days: a same-day recap of what was agreed, what happens next and who does what (up to 100 words), then the specific next step on day +7 if nothing has moved (up to 50 words). A short accurate recap within hours beats a careful one sent Monday.

**What if nothing calls for a stop?** The sequence continues in the prospect's medium, never with two messages in the same 48 hours.

Every stop reason gets recorded for the next run, because contacting someone the owner already burned is worse than no contact.